**The fallback summarizer that orphans a pending result**

An event-booking agent has a home-made fallback: whenever the automatic recap is empty, it writes its own and starts a new conversation. One day that happens while a venue availability search, an async tool call, is still running, and the search result later has nowhere to go.

The agent uses threshold compaction (beta, `compact_20260112` edit) on a Claude API message thread, where an empty recap is a `compaction` block with `content` set to `null`. The fallback must not run while a call's latest `tool_result` has `status: "running"`. A thread started from a self-written summary doesn't contain the call, so the later results have no call to answer.

Two options keep the call: sending the same request again, or sending the full conversation without `thread`. If `stop_reason` is `"refusal"`, meaning safeguards blocked the summary, the agent sends the full conversation without `thread`.